A team that wants to hand off work from inside a Slack thread can mention @Claude in the channel. The thread gets read, the connected tools get used, and a report comes back once the work is done. Memory of what happens in each channel means nobody has to re-explain long-running work, and with permission Claude can monitor a channel and step in unprompted. Anthropic's name for this Slack teammate, described as a beta in September 2026, is Claude Tag.